A repository administrator at a travel booking company is puzzled. The automated test of the team's Claude prompt showed a red X on a pull request, yet the change was merged anyway. He searches the workflow file for a setting he missed and finds nothing.

The setting isn't in that file. The test is a smoke eval, a few eval cases run in CI on each pull request, and its failure stops a merge only when a branch protection rule makes it a required check. A required check must pass before a pull request can merge. The rule belongs to the branch, not to the workflow file, and without it a red X is just a warning. Once he turns the rule on and marks the smoke eval as required, a score below the passing threshold blocks the merge until the check goes green.